Customer-managed keys (CMEK) let you encrypt your Claude data with a key kept in your own key management service. When you don't attach one, Anthropic encrypts the data with an Anthropic-managed key. Attaching a customer-managed key can't be undone and turns off some features, so check what's turned off first. On a workspace that already serves traffic, the key can need up to a day to take effect.